**An eval score tainted by 400s is not a clean starting point**

If earlier eval runs hit 400s because replayed `thinking` blocks failed to match their conversations, the resulting score is not a clean reference for the current harness. Two other numbers are taken ahead of all fixes, on one shared test slice: what fraction of conversations break at least once, and at which turn each first does so. On Claude models with preserved thinking, such as Claude Opus 5.5, this pair is the preserved-thinking migration baseline.